**Q: One of my Claude sessions just says "Chrome on macOS." What is that describing?**

That text is the "Device and browser" field, which appears on each entry in Claude's Active sessions list under Settings > Account (the list is titled "Where you're logged in" in the updated Settings layout). It shows the browser and the operating system that were used for that session. "Chrome on macOS" therefore means a login to your Claude account through the Chrome browser on a machine running macOS.

To decide whether the session is yours, read this field together with the approximate location and the last-updated time on the same entry.